An outcome in a Managed Agents session of the beta Claude API is finished once it reaches `satisfied`, `failed`, `interrupted` or `max_iterations_reached`, and from then on its evaluation entry carries a timestamp in `completed_at`. Before that point the timestamp is null, and the outcome is in one of three non-terminal states: work not yet begun (`pending`), the agent producing or revising (`running`), or the grader scoring (`evaluating`). All seven states are values of the `result` field on entries in `outcome_evaluations`.